Model support in Claude Managed Agents (beta) spans five families. Fable: `claude-fable-5-2`, `claude-fable-5-1`, `claude-fable-5`. Mythos: `claude-mythos-5-2`, `claude-mythos-5-1`, `claude-mythos-5`, `claude-mythos-preview`. Opus: `claude-opus-5-6`, `claude-opus-5-5`, `claude-opus-5`, `claude-opus-4-8`, `claude-opus-4-7`, `claude-opus-4-6`, `claude-opus-4-5-20251101`. Sonnet: `claude-sonnet-5-6`, `claude-sonnet-5-5`, `claude-sonnet-5`, `claude-sonnet-4-6`. Haiku: `claude-haiku-5-5`, `claude-haiku-4-5-20251001`. The feature is in beta on the Claude API and on Claude Platform on AWS, under the header `managed-agents-2026-04-01`.